**What project, model and AWS region does Anthropic's re:Invent 2025 coding agent demo use if I change nothing?**

Out of the box, the archived Long-Horizon Coding Agent Demo sets `PROJECT_NAME` to `canopy`, so it reads the build plan in `prompts/canopy/`. `DEFAULT_MODEL`, which holds a Bedrock model ID, defaults to `us.anthropic.claude-opus-4-6-v1`. On the AWS side, `AWS_PROFILE` (the AWS CLI profile) defaults to `default` and `AWS_REGION` to `us-east-1`. The target GitHub repository is handled differently: `GITHUB_REPO`, written as owner/repo, is set in `Makefile.local`, which you create by copying `Makefile.local.example`. Running `make show-config` displays the values currently in use.